**`subagent_type: "fork"` in Claude Code**

`subagent_type: "fork"` requests a forked subagent, which inherits the full conversation and the prompt cache. Claude Code 2.1.232, released on August 13, 2026, turned subagent forking on by default.

```
subagent_type: "fork"
```

That version also changed where spawned agents run. In interactive sessions, agent spawns that are not agent-team teammates began running in the background by default.